**Approval checklist: what you accept when you enable risk detection**

Use this list before signing off on risk detection, the session review feature for self-hosted Claude Managed Agents.

1. **The use case fits.** Risk detection suits agents that work with code, credentials, or internal systems. It can show when an agent misuses that access, which spares your team from reading every session history.

2. **The server supports it.** Some servers can't run risk detection, so confirm availability for yours.

3. **Session content goes to the inference provider.** A check sends the content of each session it reviews. If a credential appears in a tool result, that credential is sent too.

4. **Your organization pays for checks.** Each review is a call to Claude Haiku 5.5 through your inference provider, billed to your organization.

5. **Results are imperfect.** Claude Haiku 5.5 can miss risky behavior, and it can flag a session by mistake. Very large sessions are skipped by checks, so they go unreviewed.

6. **Reviews outlast sessions.** The reviews are kept in your database, and removing a session does not remove its review.

7. **The scope is decided.** You pick the agents to review. The recommended choice is all agents, because agents created afterward are then included with no further action. Weigh items 3 and 4 with that scope in mind, since the reviewed sessions of those later agents are also sent to the provider and billed.